**The history shows an answer your client never logged**

A custom tool call in a Claude Managed Agents session with async tools already has a result, yet your client hasn't replied. That result came from elsewhere: either the server closed the call and recorded an error, or a script with an accepted credential answered it. After you have replied, authorship is harder to establish, because the call ID matches regardless of the writer. For that reason, don't treat a `user.custom_tool_result` event as evidence that a person approved anything; track the calls your own client allowed.